**Worked example: updating holiday hours for a Zoom Phone call queue**

A developer is asked to change the holiday hours on a support team's call queue and follows the call handling reference in the phone skill of the Zoom Plugin, a Claude plugin for Zoom integrations.

The first question is whether the target is supported. It is, since the reference lists call queues alongside users and auto receptionists as the three extension targets of the Zoom Phone call handling API.

Next comes the choice of subsetting, meaning the part of the configuration to change. The common ones are `custom_hours`, `holiday`, `call_handling` and `call_forwarding`. This job concerns `holiday`. The developer leaves `call_forwarding` alone, noting that the reference labels it user-focused.

The work then follows the reference's five-step pattern. The developer reads the queue's current settings snapshot with `GET` and builds a small, typed patch payload for the one subsetting. Because business, closed and holiday hours are meant to be updated independently, the change touches holiday hours only. If the payload includes an external phone number, that number is validated for E.164 formatting. Finally, the previous settings are stored so that the queue can be rolled back.

Suppose the developer borrows routing code from an earlier project. The reference warns that routing field names differ between docs sections and old implementations, so the borrowed names need checking. It also cautions that enum and action values may evolve, which applies to any such values in the older code.